Of the random values made for a Claude login, `state` and `nonce` go into the redirect as they are, while the code verifier is represented only by its `S256` hash, `code_challenge`. Add what identifies the app and its request (`client_id`, `redirect_uri`, `scope`) plus the constants `response_type=code` and `code_challenge_method=S256`, and the count reaches eight. Together they form the query string of the authorization URL in Sign in with Claude, a Beta Service on Claude Platform. Keep the verifier itself out of that URL.